Partners integrating with a parcel-tracking service keep asking how many calls they may make. Its support bot retrieves the right snippet, then tells Claude in the prompt to "mention the link," and the developer parses links out of the prose afterwards.

The Claude API has a content block for retrieved material that can be cited. In the C# SDK it is `SearchResultBlockParam`, with a `Source`, a `Title`, a `Content` list of text and a `Citations` setting. It goes in the same `List<ContentBlockParam>` as the message's other blocks:

```csharp
Content = new List<ContentBlockParam>
{
    new SearchResultBlockParam
    {
        Source = "https://docs.example.com/api",
        Title = "API Reference",
        Content = [new() { Text = "Rate limit: 1000 requests per hour." }],
        Citations = new() { Enabled = true },
    },
    new TextBlockParam { Text = "How many requests can we send?" },
},
```

The inner `Content` accepts square brackets, while the message's outer `Content` needs the explicit list. Citations to this block in the `claude-opus-5-6` response use `CitationsSearchResultLocation`.